Someone cleaning up keys in AWS KMS should first check whether a key is attached to a workspace on Claude Platform on AWS. Should such a key be deleted, the data under its protection is beyond Anthropic's ability to restore. This applies to keys attached to workspaces through customer-managed encryption keys, the feature abbreviated as CMEK.